An `allow-scripts` entry for `@anthropic-ai/claude-code` in the user npm config has a lasting effect rather than a one-time one. With it saved, npm runs Claude Code's install scripts on every later install and update, which is what a global npm 12 install needs, since npm 12 otherwise skips the postinstall step that places the binary. The entry also reaches beyond the global install: npm runs those scripts in project installs whose `package.json` sets no `allowScripts`.